`Stay` is an option in Claude Code's `Background this session?` dialog that lets a dynamic workflow's subagents finish before you background the session. The dialog appears if you press `←` or run `/background` while any of those subagents are still running, and it states how many there are. The choice matters for token use: a workflow continues in a background session only when Claude relaunches it, and on relaunch every subagent that was mid-run at the time of backgrounding starts over and spends its tokens a second time. Background sessions are managed in agent view, a research preview.